Before her team plans anything larger, an engineering manager wants a small test: one question sent to Claude through the company's Google Cloud project, from Python.

A basic request with the Anthropic Python SDK is enough. After installing the SDK with its `[vertex]` extra, she creates an `AnthropicVertex` client, which is the SDK's client for Vertex AI, and calls `client.messages.create`:

```python
from anthropic import AnthropicVertex

client = AnthropicVertex(region="global", project_id="your-project-id")
model = "claude-haiku-4-5@20251001"

message = client.messages.create(
    model=model,
    max_tokens=1000,
    messages=[
        {
            "role": "user",
            "content": "What is quantum computing? Answer in one sentence"
        }
    ]
)
```

She replaces `"your-project-id"` with her Google Cloud project ID. The call supplies all three required parameters: the model name, a cap of 1000 tokens on the response, and a conversation of one user message.